Calling `client.files.download(file_id)` in the Anthropic Python SDK fetches a file from the Claude Files API, provided the code execution tool or a skill created that file. User-uploaded files cannot be downloaded. The call returns a content object, and that object's `write_to_file` method saves the file under the path you pass to it.

```python
import anthropic

client = anthropic.Anthropic()

# The ID must belong to a file created by the code execution tool or a skill
file_content = client.files.download("file_011CNha8iCJcU1wXNR6q4V8w")
file_content.write_to_file("output.txt")
```

The Files API is out of beta, so `client.files` takes no beta header. This usage needs SDK 0.124.0 or later.